**Q: Reviewers keep asking what our grading criteria actually were. Can the hillclimb state carry the rubric text? Also, I never listed runtime stats, yet cost and latency show up. Why?**

The rubric goes in `metrics_md`, an optional top-level string in the hillclimb `state.json` that holds free text written in markdown.

The runtime stats come from a fallback. `perf_fields` is an optional `PerfField[]` naming the runtime fields that the report surfaces, and each entry has the shape `{ id: string, label?: string, unit?: string }`. When `perf_fields` is absent, the renderer uses its default set: `cost_usd`, `in_tokens`, `out_tokens`, `web_searches`, `tool_calls` and `latency_s`. Supply your own array to surface different fields.